**Q: I'm debugging missing CloudWatch logs in Anthropic's re:Invent 2025 coding agent demo. My understanding is that OpenTelemetry auto-instrumentation hooks Python's logging module but ignores print statements. Have I got that right?**

That is right, and it is one of three diagnostic steps that LEARNINGS.md suggests in the archived repository anthropics/riv2025-long-horizon-coding-agent-demo. Because OTEL (OpenTelemetry) auto-instrumentation patches the `logging` module and not `print`, the document says to check whether using `logger.info()` versus `print()` matters. A second step is to inspect the `CMD` or `ENTRYPOINT` in the `Dockerfile` and see whether it includes `opentelemetry-instrument`. The remaining step is to add this setting to the runtime environment variables and retest:

```
OTEL_LOGS_EXPORTER=otlp
```